**Q: I put my rules in the first prompt to my Claude Agent SDK agent and assumed they'd last the whole session. Late in a long run it stopped following them. Why?**

An opening prompt isn't guaranteed to last. When a conversation grows long, the Agent SDK compacts it, which means older messages are replaced with a summary. Specific instructions from early in the conversation may not make it into that summary.

Move rules that must always apply into CLAUDE.md, and load that file through the `settingSources` option. CLAUDE.md content is re-injected on every request, so it is still present after a compaction, whereas the initial prompt is part of the history that gets summarized.